A QA engineer, Oleg, installed a Claude Code plugin ten minutes ago in order to use its review skill, yet he can't run the skill. He is about to reinstall everything.

A more orderly check exists. A plugin is a directory of components installed as one unit, and it has to be present at three layers before its skill becomes runnable:

- **Settings**: these record the marketplaces (plugin catalogs) he has added and which plugins are enabled.
- **Disk**: `~/.claude/plugins/` contains whatever Claude Code has fetched and installed.
- **Session**: plugins load at startup, or when he reloads plugins.

Oleg confirms the plugin is enabled in his settings, looks for it under `~/.claude/plugins/`, and then considers his session. If it began before the install, reloading plugins or starting a new session is the remaining step.